`blocked_path` and `decision_reason` are `ToolPermissionContext` fields that tell a Python Agent SDK permission callback what lies behind a request.

```python
blocked_path: str | None = None
decision_reason: str | None = None
```

`blocked_path` is the file path that triggered the permission request, when applicable, for example when a Bash command tries to access a path outside allowed directories. `decision_reason` is the reason the request was triggered. It is forwarded from a PreToolUse hook's `permissionDecisionReason` when the hook returned `"ask"`.